**Decision guide: removing things with the Zoom Phone API**

This guide follows the Phone endpoint inventory of the partner-built Zoom plugin in the anthropics/knowledge-work-plugins repository. Find the object that you want to remove, then choose the operation.

**Is it a call recording?** Send `DELETE /phone/recordings/{recordingId}` (`deleteCallRecording`). If the aim is to change the recording's auto delete field, use PATCH on that path (`UpdateAutoDeleteField`) instead. A status update goes to `PUT /phone/recordings/{recordingId}/status` (`UpdateRecordingStatus`).

**Is it a directory backup routing rule?** The Routing Rules tag deletes one with DELETE (`deleteRoutingRule`) on `/phone/routing_rules/{routingRuleId}`, a path that also takes GET (`getRoutingRule`) and PATCH (`updateRoutingRule`). The tag's other two operations, out of five, are on `/phone/routing_rules`: GET (`listRoutingRule`) lists rules and POST (`addRoutingRule`) adds one.

**Is it a setting template?** The plugin's inventory shows no delete operation under the Setting Templates tag. Its four operations list templates (GET, `listSettingTemplates`) and add them (POST, `addSettingTemplate`) on `/phone/setting_templates`, and they read (GET, `getSettingTemplate`) and update (PATCH, `updateSettingTemplate`) a template on `/phone/setting_templates/{templateId}`.

**Is it a member of a shared line group?** For one member, use `DELETE /phone/shared_line_groups/{slgId}/members/{memberId}` (`deleteAMemberSLG`). To unassign members through the shorter path, send DELETE to `/phone/shared_line_groups/{slgId}/members` (`deleteMembersOfSLG`). POST on that shorter path (`addMembersToSharedLineGroup`) adds members.

**Is it a shared line group's phone number?** Check how many numbers should go. `DELETE /phone/shared_line_groups/{slgId}/phone_numbers/{phoneNumberId}` (`deleteAPhoneNumberSLG`) unassigns just one. Without the `phoneNumberId` segment, `DELETE /phone/shared_line_groups/{slgId}/phone_numbers` (`deletePhoneNumbersSLG`) unassigns all of the group's numbers. Numbers are assigned with POST on that same path (`assignPhoneNumbersSLG`).